# Planning memo: changing models or platforms for an agent that relies on parallel tool use

Our agent depends on Claude requesting several tools in one response. The Claude API calls this parallel tool use. It is the default on supported models, and it can be turned off if a workflow requires that. Before we switch a model ID or a hosting platform, the target has to appear in the tables below.

| Family | Model IDs with parallel tool use |
|---|---|
| Fable | `claude-fable-5-2`, `claude-fable-5-1`, `claude-fable-5` |
| Mythos | `claude-mythos-5-2`, `claude-mythos-5-1`, `claude-mythos-5`, `claude-mythos-preview` |
| Opus | `claude-opus-5-6`, `claude-opus-5-5`, `claude-opus-5`, `claude-opus-4-8`, `claude-opus-4-7`, `claude-opus-4-6`, `claude-opus-4-5-20251101` |
| Sonnet | `claude-sonnet-5-6`, `claude-sonnet-5-5`, `claude-sonnet-5`, `claude-sonnet-4-6` |
| Haiku | `claude-haiku-5-5`, `claude-haiku-4-5-20251001` |

Two of these IDs end in a date: `claude-opus-4-5-20251101` and `claude-haiku-4-5-20251001`.

| Platform | Status of parallel tool use |
|---|---|
| Claude API | stable |
| Claude Platform on AWS | stable |
| Amazon Bedrock | stable |
| Amazon Bedrock (bedrock-runtime) | stable |
| Claude Models on Google Cloud (Anthropic managed) | stable |
| Claude Models on Google Cloud (Google managed) | stable |
| Microsoft Foundry | stable |

Three proposals are open. Moving the summarizer from `claude-sonnet-4-6` to `claude-sonnet-5-6` stays within the supported models. Trying `claude-mythos-preview` for research jobs does too. Hosting on Microsoft Foundry puts us on a platform where the feature is stable, as it is on all seven platform entries.